# Roles and IAM actions: the two controls behind the Claude Console on Claude Platform on AWS

Claude Platform on AWS is operated by Anthropic and reached through an AWS account. What a person can do in its Claude Console depends on two separate controls.

**The Console role.** A user signs in as **Admin** or **Developer**. Developer carries read access to usage, cost, and rate limit information. Admin opens every page and setting available for Claude Platform on AWS, and it is the role that requests higher rate limits and sets monthly spend limits for the organization and its workspaces.

**IAM action checks.** These apply only to traffic that passes through the AWS gateway. When a page, or one part of a page, reads and writes without the gateway, its requests reach Anthropic directly and no IAM action is evaluated. **Usage**, **Cost**, **Logs**, **Spend limits**, and the **HIPAA compliance** card work entirely this way. Three more pages skip the gateway apart from a single element each:

| Page | The element that uses the gateway |
| --- | --- |
| **Rate limits** | **Request higher limits** button |
| **Agents overview** | The list of agents |
| **Compliance** | **Compliance API** toggle |

Setting a spend limit shows how the two controls divide the work. The page makes no IAM action check, and the change needs the Admin role, so the question that matters is who may select Admin.

That choice is limited in AWS IAM. Allow `aws-external-anthropic:AssumeConsole` only in a statement with a condition on `aws-external-anthropic:Capability`, whose value is `admin` or `developer`. The restriction holds only while no other statement allows the permission. A second, unconditioned allow, including a broad `aws-external-anthropic:*`, makes both roles selectable again.